**I'm helping with our rollout, but I'm not an Owner on our Claude Enterprise org and I've never set it up before. I figured that locks me out of the Claude Academy deployment course. Does it?**

No, you can take it and finish it. "Deploying Claude Enterprise with Confidence" on Claude Academy assumes no prior exposure, so being new to the setup is fine. Owner access to your Claude Enterprise organization isn't required to finish the course either. It does help you work along, because the five decisions the course covers (Structure & Identity, Access, Governance, Spend, and Visibility) are organization-wide settings that take Owner-level access. The course is written for people leading a rollout and for people assisting with one.